**Q: Hi, fairly new to running this. Our Docker Compose host has a small disk, and I'm upgrading self-hosted Claude Managed Agents from 0.16.0. How long do session workspaces stick around, and can I make that shorter?**

Each session's `/workspace` usually stays for 7 idle days, so an upgrade from 0.16.0 or earlier to 0.20.0 on Docker Compose needs disk space left free for those directories.

To shorten the period, set `CMA_SANDBOX_WORKSPACE_KEEP` in `.env` to a value such as `3d`:

```
CMA_SANDBOX_WORKSPACE_KEEP=3d
```

A shorter period means that idle workspaces occupy your disk for fewer days, but you still need room for the ones being kept.